Product descriptions on a handmade-goods marketplace are drafted by Claude, and the team relies on those drafts carrying Claude's text watermark. A developer, calling Claude with an official OpenAI SDK, is about to add a "creativity" slider that changes `temperature` and `top_p`.

The slider conflicts with the watermark. In the OpenAI SDK compatibility layer, depending on the model, text generated for a request that sets `temperature` or `top_p` to a value other than the Claude API's default might not carry the text watermark. An application that relies on it should omit both parameters.

A second rule points the same way. On Claude 4.7 and later models and Claude Mythos Preview, this layer returns a 400 error for a `temperature` below 1 or a `top_p` other than `0.99`. The marketplace's requests should leave both fields out.